The server-side agentic loop is the mechanism by which the Claude API runs server tools such as web search. Inside this loop the API executes each tool call itself, so the application writes no execution code for those tools. The loop is not guaranteed to finish within one response: on a long-running turn the API might pause it and return `stop_reason: "pause_turn"`, and the calling code has to handle that value to let Claude continue its turn.